`ClaudeModel`, viewed in Xcode, shows which model constants are currently available in Claude for Foundation Models, the beta Swift package. New Claude models arrive as new constants in package releases. An ID without a compiled-in constant is handled by constructing a `ClaudeModel` with explicit capabilities, and the package deliberately has no shorthand that guesses them. The ID below is illustrative.

```swift
let model = ClaudeModel(
  id: "claude-experimental-x",
  capabilities: .init(samplingParams: false, effortLevels: [.low, .high])
)
ClaudeLanguageModel(name: model, auth: auth)
```